**Burden analysis in `subpoena-triage`**

The burden analysis in the `subpoena-triage` skill, which belongs to the litigation-legal plugin of Anthropic's claude-for-legal repository, covers the custodians implicated, the systems searched and the time period. It gives a rough estimate of volume on a four-level scale: small, medium, large or extreme. Cost is the last element. The skill notes that third-party responders may have cost-shifting available, and that this must be checked against the rule researched for the forum.